**Missing field or null value: completion times in Claude Academy**

Code that parses Claude Academy enrollments from the Admin API meets three cases for the completion time. An unfinished enrollment, such as one whose status is `{"type": "in_progress"}`, has no such field at all. A finished one with a known date holds a time in UTC. A finished one with an unknown date holds `null`. Finished means that `status.type` is `completed`, a final status, and the field that only this status carries is `status.completed_at`.